**`--continue`, `--resume`, and hook-injected context**

`--continue` and `--resume` reopen an earlier Claude Code session, and they don't re-run mid-session hooks such as `PostToolUse` or `UserPromptSubmit` for past turns. Claude Code stored each hook's `additionalContext` text in the session transcript and replays that saved copy, so timestamps or commit SHAs in it go stale. `SessionStart` hooks do run again, with `source` set to `"resume"`, or to `"fork"` when `--fork-session` was added, which lets them refresh their context.